`client.messages.create` in the Anthropic Python SDK takes a `speed` argument, and passing `"fast"` runs Claude Opus 5.5 in fast mode, the premium option with up to 2.5x output tokens per second. The rest is a normal Messages call, and the reply is read by looping over the content blocks and printing the text ones.

```python
import anthropic

client = anthropic.Anthropic()

response = client.messages.create(
    model="claude-opus-5-5",
    max_tokens=4096,
    speed="fast",
    messages=[
        {"role": "user", "content": "Rewrite this parser so each step is its own function"}
    ],
)

for block in response.content:
    if block.type == "text":
        print(block.text)
```